**Three levels, one per person**

Oskar looks after Claude access at a staffing agency. Its leadership thinks in levels instead of departments: senior consultants get everything, regular staff get most things, and temporary assistants get very little. He wants to be able to state anyone's access in a word.

The tier-based pattern for Claude Enterprise role-based permissions matches this. Oskar creates distinct custom roles as tiers:

- "Full Access" with all features
- "Standard Access" with most features
- "Restricted Access" with minimal features

Each member then goes into exactly one group, and each group is assigned to one tier. Keeping to a single group matters because permissions are additive, so a second group would layer its grants onto the first. Base plus additive roles is the recommended approach for most organizations, and tiers are one of the common alternatives.